A developer at an e-learning company pointed `certificates.caSecret` at a Secret holding a new self-supplied certificate authority (CA) for a Claude Enterprise MCP tunnel. He now needs the deployment to produce a server certificate signed by it.

The setup component issues that certificate. With Helm, he runs setup in each cluster by upgrading with `setup.force=true`, at the chart version and digest from his records:

```bash
helm upgrade mcp-tunnel \
  oci://us-docker.pkg.dev/anthropic-public-registry/charts/tunnel:<chart-version>@<chart-digest> \
  -n mcp-tunnel \
  -f values.yaml \
  --set setup.force=true
```

A team on Argo CD skips this command. It runs one full sync with `setup.skip: false` and afterward returns the value to `true`. The CA must already be added to the tunnel with an Owner before this step, which puts the new certificate in service. Checking the certificate comes next.